Anthropic's webinar "Building on the Claude Platform: Claude Fable 5 and model orchestration patterns" names four ways to manage cost. They are effort levels, prompt caching, batch processing, and task budgets. Cost management with these four tools is one of the session's listed learning goals, alongside building an eval suite, choosing the right model for the right task, and applying the advisor and orchestrator strategies.